A 400 error that appears after switching a Claude API request from Claude Sonnet 4.6 to Claude Sonnet 5 can come from a leftover manual thinking budget:

```
thinking: {type: "enabled", budget_tokens: N}
```

This setting is manual extended thinking. Claude Sonnet 4.6 deprecated it, and Claude Sonnet 5 no longer accepts it, so the setting has to be taken out during migration. Thinking remains available on `claude-sonnet-5` through adaptive thinking, which is the default and needs no opt-in.